Spend lives in two CSVs and conversions live in a third, so Rashid spends each Friday pasting them into one master sheet with lookup formulas that break when a column moves. He handles advertising for a language-tutoring startup.

Claude Cowork removes the stitching step when the sources sit together. With the Google Ads, Meta, and GA4 exports in one working folder (the folder on his machine that Cowork reads from and writes to), the analysis joins spend to conversion across platforms.

Rashid drags google-ads-export.csv, meta-ads-export.csv, and ga4-conversions.csv into the same folder and points Cowork at it. He then asks it to analyze the campaign's ad performance and build the recap deck covering what worked, what didn't, and what to change next time. He leaves the three files separate, and Cowork does the cross-platform join.